# Two approaches to spatial transcriptomics in scvi-tools

Spatial transcriptomics technologies such as Visium capture gene expression at defined spatial locations, called spots. Many platforms have multi-cellular resolution, so the expression measured at a spot can come from several cells.

Anthropic's bio-research plugin, kept in the GitHub repository anthropics/knowledge-work-plugins, addresses this kind of data in its scvi-tools skill. The skill's reference file `references/spatial_deconvolution.md` covers two scvi-tools methods: DestVI for deconvolution and resolVI for building spatial models.

**DestVI.** Deconvolution here means estimating the proportion of each cell type at each spot. DestVI performs it by variational inference and relies on a single-cell reference to do so.

**CondSCVI.** A third model supports the first. CondSCVI, or conditional scVI, is the reference model for DestVI, and the DestVI workflow requires it. The order is fixed: CondSCVI is trained on the single-cell reference data, and DestVI is trained on the spatial data afterwards.

**resolVI.** This method is semi-supervised. It learns cell type assignments and spatially-aware representations directly from spatial data, and it can optionally use initial cell type predictions, for example ones obtained from a reference. Its gene expression patterns account for spatial context.

The classes sit in different modules. DestVI and CondSCVI are reached as `scvi.model.DestVI` and `scvi.model.CondSCVI`. resolVI is in `scvi.external`, not `scvi.model`, and its class is `scvi.external.RESOLVI`.

| Method | Role |
|---|---|
| DestVI | Estimates cell type proportions per spot |
| CondSCVI | Reference model required by DestVI |
| resolVI | Learns spatially-aware representations |